# FAQ: things that moved, changed name or went away in Claude Desktop, June 2026

**Where did the "Projects" tab in Code go?**
Claude Desktop v1.13576.0 (2026-06-16) changed its name to "All sessions". The tab also grew in scope: sessions that belong to no project were listed together with project sessions, and a multi-select Environment filter was added.

**Does find-in-page still miss text that is scrolled out of view?**
That limit ended with v1.13576.0, which made find-in-page search the entire session transcript. The find bar also began to take keyboard focus reliably when opened.

**Why is there no included-runs indicator for routines?**
v1.14271.0 (2026-06-18) removed it. Routines in Code previously had a separate daily included-run limit, and that release changed them to count against your regular usage limits.

**Can connector extensions be installed from a local `.mcpb` or `.dxt` file on a third-party deployment?**
Support for that was removed from third-party (3P) deployments in v1.15200.0 (2026-06-23), for both file types.

**Did the flat bootstrap-response schema go away too?**
It did not go away in that release. v1.15200.0 published a v2 bootstrap-response JSON schema in a nested format for 3P deployments, and the v1 flat schema remained supported.

**What happened to the "Create workspace folder?" prompt?**
On 3P deployments, v1.14271.0 removed it for folders that an administrator configured. The same release gave the `allowedWorkspaceFolders` setting a per-folder pre-select option, so such a folder can appear as a ready chip when a user starts a new task.